A developer who wants to read an organization's Messages API rate limits programmatically, for example to see the configured `requests_per_minute` value for a model family, can get them from the Claude API itself. The operation for this job is List Organization Rate Limits, found among the beta organization endpoints. It uses the HTTP method GET and the path `/v1/organizations/rate_limits`, and what comes back describes the limits of the organization making the call.